**I'd like an environment that only my account can see. I'm in an API organization, so I just pass `"scope": "account"`?**

That request will be rejected. In the Claude API's beta Create Environment call (`POST /v1/environments`), `scope` sets visibility and has two values: `"organization"` makes the environment visible to all accounts, and `"account"` restricts it to the owning account. API organizations, however, support only `"organization"`, and `"account"` is refused for them.

The parameter is optional. When you leave it out, the default depends on the organization type. For an API organization, the explicit form that works is:

```json
{"name": "python-data-analysis", "scope": "organization"}
```